The systems administrator at a research institute gets a ticket: after a GPU server was rebuilt, a scientist's scvi-tools environment reports that PyTorch and CUDA do not match. The administrator wonders whether a particular release is to blame.

According to the scvi-tools environment setup reference in the bio-research plugin (anthropics/knowledge-work-plugins), a CUDA version mismatch can occur with any version. The cause is an incompatibility between PyTorch and CUDA, and the solution is to reinstall PyTorch for the CUDA version on the machine.

The administrator first checks which CUDA version is installed:

```bash
nvidia-smi
nvcc --version
```

Then comes the matching install command, of which the reference lists one per CUDA version:

```bash
# CUDA 11.8
pip install torch --index-url https://download.pytorch.org/whl/cu118

# CUDA 12.1
pip install torch --index-url https://download.pytorch.org/whl/cu121
```